A developer building a terminal-based chess tutor in Ruby streams Claude's replies, and she wants Claude's reasoning to appear in a side panel while the answer prints in the main window. Her current loop, `stream.text.each`, yields only text deltas.

The streaming helpers in the Anthropic Ruby SDK give thinking its own event type. She iterates over the `MessageStream` returned by `client.messages.stream` and matches `Anthropic::Streaming::ThinkingEvent`. Its `event.thinking` is a String, and its `event.snapshot` holds the accumulated thinking so far, so the side panel can be redrawn without manual concatenation. A separate class, `Anthropic::Streaming::SignatureEvent`, exposes `event.signature`, the signature from a `signature_delta` event.

```ruby
stream.each do |event|
  case event
  when Anthropic::Streaming::ThinkingEvent
    event.thinking # String
    event.snapshot # The accumulated thinking so far
  when Anthropic::Streaming::SignatureEvent
    event.signature # Signature from a signature_delta event
  when Anthropic::Streaming::TextEvent
    print(event.text)
  end
end
```